A freight broker's quoting tool preloads its long instructions each morning with an output limit of zero, and the Claude API answers with `invalid_request_error`. The developer had reused the request builder that serves live quotes.

The technique is prompt cache pre-warming: a Messages API request with `max_tokens: 0` writes the cache and generates nothing. The API rejects such a request when any of these four settings is present:

- `stream: true`
- extended thinking, `thinking.type: "enabled"`
- structured outputs, `output_config.format`
- a `tool_choice` of `{"type": "tool", ...}` or `{"type": "any"}`

All four imply output, which a zero-token budget cannot produce, so the warm-up request must set none of them. One caution applies: the thinking configuration and `output_config.effort` are rendered into the prompt, so a pre-warm whose values differ from live traffic can write an entry that live traffic never hits.